Musicians upload chord charts to a rehearsal app so that an agent can transpose them, and the app later offers a button to fetch the original chart. On the company's self-hosted Claude Managed Agents server, which runs on Kubernetes, the upload step fails.

Uploads use the Files API, which is off after installation and needs a server setting. Setting it up makes uploads possible, but three limits still shape the design:

- Clients can't download uploaded files, so the button for the original chart has to be served from the app's own copy.
- Workers that you start yourself don't get files.
- On Kubernetes, sandboxes get files only after copying is also turned on.

For this app, the developer sets up the Files API and then turns on copying, because the first step alone leaves the charts out of the sandbox.